**Self-test: five scenarios for self-hosted scheduled deployments**

Each scenario concerns self-hosted Claude Managed Agents, where a scheduled deployment starts an agent session at set times.

**1.** Priya, an administrator, signs in and creates a schedule whose agent needs a skill owned by Tom. The save succeeds. Will it run?
*No. Runs created under a person's sign-in get the `user` role's default access, administrator or not. Every run that needs another person's skill, subagent or memory store is refused.*

**2.** Someone archives a vault that a schedule uses. What follows?
*The server refuses the run and pauses the schedule, as it does whenever something the schedule uses is archived or missing. List the runs with errors using the server API key, and fix the deployment from each error.*

**3.** A list request passes `created_by_ids[]` with one person's subject but returns the whole company's deployments. Why?
*A beta is missing. The filter needs both `managed-agents-2026-04-01` and `self-hosted-2026-12-01`; otherwise the server lists everyone's. The subject must be percent-encoded, and the subject `server` selects deployments made with the server API key.*

**4.** After the team swaps the built-in roles for its own authorization service, the nightly job vanishes quietly. Is this a bug?
*No. Scheduled deployments aren't available in that configuration, and existing ones stop without an alert. A scheduler such as cron has to start each session.*

**5.** A schedule that fires every 20 minutes meets a rate limit. When is the retry?
*There is none. Temporary errors are retried every 2 minutes for up to an hour, except on schedules that run more often than hourly.*